A bakery owner is drafting the instructions for a clip in which a presenter praises the morning croissants. He has written a long description of her hair, her sweater, the counter and the clinking cups, and he is unsure how much of it is needed.

The UGC video pipeline in the QuickDesign skill (quickdesign plugin, anthropics/claude-plugins-community) says segment prompts for Seedance 2.0 R2V, its reference-to-video model, use `@Image1` references and not verbatim identity descriptions. `@Image1` labels the reference image. The standard skeleton is:

```
@Image1 in the same exact setting throughout.
<one-sentence action/state for this segment>.
He/She/The person says: "<verbatim quoted speech>".
No music score. No subtitles or on-screen text.
Vertical 9:16 format.
```

The "in the same exact setting throughout" pin handles location continuity. The suppression lines for music and subtitles stay minimal, and wanted ambient sounds such as his clinking cups are not enumerated.